**Hi! My orchestrating agent localizes search to one country and I'd like one subagent to use another. Will the two locations clash?**

They won't. In a Claude Managed Agents multiagent session (beta, header `managed-agents-2026-04-01`), `user_location`, which localizes `web_search` results, is never combined across agents. Neither is `max_content_tokens`, which caps how much fetched page content `web_fetch` puts into the context. A thread resolves each setting in this order:

1. The value in its own tool configuration, if set
2. The value from the agent that called it
3. The current configuration of the session's agent

Set `user_location` on that subagent and its thread uses that value. Domain lists behave differently: every `allowed_domains` and `blocked_domains` list that applies to a thread is enforced at once.